**How to get charts and dashboards from the Allium plugin**

According to its Claude marketplace listing, the Allium plugin queries blockchain data on 135+ chains and lets a user search schemas, run SQL, and build queries, charts and dashboards in Allium Explorer. Three of its parts handle the visual side of that work, and each answers a different request.

1. **Start from Explorer queries.** All three parts work from queries. The dashboard-builder agent in particular creates or updates a dashboard from queries that already exist, so those queries come first.

2. **Put a visual on a query result.** The explorer-visuals component attaches charts to Allium Explorer queries. It applies when the user wants any of these on a result: a chart, graph, pie, table, map, sankey, treemap or value card.

3. **Ask for the dashboard.** A request for a dashboard, a report page, or a set of charts laid out together is the trigger for the dashboard-builder agent. The same agent covers both making a new Allium Explorer dashboard and updating one.

4. **Create, edit or arrange it.** The dashboard-design component builds and updates Explorer dashboards with `set_dashboard`. It is for cases in which the user wants a dashboard created, edited, or laid out from Explorer queries.

The unit of work separates these parts. A treemap on one query result belongs to explorer-visuals. A page that arranges several charts belongs to the dashboard-builder agent and the dashboard-design component, which share the job of creating and updating dashboards.